**Is counting on bedrock-runtime an Opus-only thing?**

*I've always heard that bedrock-runtime lets you count tokens just for the Opus models, so I skipped it for our Sonnet and Haiku traffic. Was that a mistake?*

Possibly, depending on your versions. Alongside Claude Opus 4.6 and Claude Opus 4.5, Amazon Bedrock (bedrock-runtime) supports token counting for one Sonnet model and one Haiku model: Claude Sonnet 4.6 and Claude Haiku 4.5. For these you can get an estimate of a message's input tokens before sending it, using Amazon Bedrock's `CountTokens` API.

The support is tied to those exact versions. Traffic on Claude Sonnet 5 or Claude Haiku 5.5, for instance, falls outside the four models that token counting covers on bedrock-runtime.